`internal` and `none` appear as nested attributes under two settings of the Anthropic Terraform provider's `anthropic_beta_workspace` resource: `inference_data_privacy.safeguards_storage`, which directs the data Anthropic's safeguards systems retain for the workspace, and `inference_data_privacy.transcripts_storage`, which directs copies of transcripts and cases. In both places the schema lists no arguments for either one. Their sibling `external` is different, since it accepts an `external_storage_id` naming the External Storage to use.